A 429 `rate_limit_error` from the Compliance API's Security posture results endpoint (`GET /v1/compliance/organizations/{organization_id}/security_posture`) means that one of two limits is used up. One is the rate limit shared across the Compliance API, and the other is a lower limit that belongs to this endpoint. The `error.message` field says which limit was hit. The client should wait for the time given in `retry-after` before sending the request again.